# Runbook: `Failed to start Claude Code` in a Python Agent SDK deployment

**Symptom.** An application built on the Python Claude Agent SDK raises a `CLIConnectionError` with the message `Failed to start Claude Code: <detail>`.

**What it establishes.** Path resolution for the Claude Code CLI found a file, and launching it failed. The `<detail>` portion comes from the operating system, so record it verbatim. A TypeScript SDK application with the same underlying problem sees its message iteration rejected by an error with no SDK class.

**Likely cause.** In either language, the resolved path most often names something unable to run, such as a directory, a text file, or a file lacking execute permission.

**Checks, in order:**

1. Look at the configured path. It must point at the `claude` executable itself.
2. Verify that the file has execute permission.
3. For a TypeScript application, also verify that the directory set in the `cwd` option exists.
4. Determine whether the failing file is the SDK's bundled binary inside a container image. If so, continue below.

**Bundled binary in a container image.** This situation has its own usual causes. The binary may not match the container's architecture or its libc, or it may have lost its execute permission while the image was built. Either of these actions addresses it:

- Reinstall the SDK as part of the image build, which makes the bundled binary match the container's platform.
- Rebuild the image for the architecture on which it runs.